**Q: I assumed every class in the handlers group of the Zoom Video SDK for Windows ends in "Handler". Can I just grep for that to find them all?**

No, that search would find only four of the six. The ones it catches are `IZoomVideoSDKPasswordHandler` (password handler), `IZoomVideoSDKRecordingConsentHandler` (recording consent), `IZoomVideoSDKCameraControlRequestHandler` (camera control requests) and `IZoomVideoSDKProxySettingHandler` (proxy settings). The Windows API reference in the partner-built Zoom plugin, kept in Anthropic's knowledge-work-plugins repository, lists two more under handlers with different endings: `IZoomVideoSDKRemoteCameraControlHelper` for remote camera control and `IZoomVideoSDKSSLCertificateInfo` for SSL certificate info. Camera control therefore appears twice, once for requests and once for remote control.